# Design note: permission updates from hooks or SDK callers can block `/tui` in Claude Code

A hook or an SDK caller can send Claude Code a permission update, which adds permission rules or directories while a session is running. Such updates affect a person who later runs `/tui` to change renderers, because the switch relaunches Claude Code. Rules are passed back to the new process as `--allowed-tools` and `--disallowed-tools`. If Claude Code can't pass a restriction along, it shows `Cannot switch renderers in this session`, changes nothing, and puts the reason in parentheses.

| What the update added | Effect on `/tui` | Reason shown |
| :- | :- | :- |
| Deny or ask rules with the `session` destination | Refused | `permission rules set for this session only` |
| Allow rules scoped to the session | Not refused | None |
| Ask rules alongside the rules passed back as `--allowed-tools` and `--disallowed-tools` | Refused | `ask-before-running rules with no command-line form` |
| A rule whose text the new command line can't carry as the same value | Refused | `permission rules a command line cannot carry intact` |
| A directory path whose text the new command line can't carry as the same value | Refused | `added directories a command line cannot carry intact` |

Session-scoped allow rules are the exception in this table. The restart drops them, and Claude Code prompts for permission again instead of refusing the switch.

Ask rules cause the third refusal for a simple reason: there is no command-line flag that expresses an ask rule, so the relaunched process could not receive it.

The last two rows concern rules and directory paths added mid-session whose text wouldn't survive the trip through a command line unchanged.